List User Activity (`GET /v1/organizations/analytics/users`) is a Claude API endpoint for Claude Enterprise organizations, called with a `read:analytics` key, and each row it returns separates activity by product. The objects are `chat_metrics`, `claude_code_metrics`, `cowork_metrics`, `design_metrics`, `office_metrics`, `science_metrics`, `chat_cowork_unified_metrics` (containing `chat` and `sessions`) and the optional `claude_tag_metrics`. The example row identifies the person with a `user` object:

```json
"user": {
  "id": "id",
  "email_address": "email_address",
  "type": "user"
}
```